**Some of our workflow runs have a null description but still have a name. Did the payload get truncated?**

Nothing was cut off. On the `workflow_run.created` event in Claude Managed Agents (beta), which announces a new dynamic workflow run, the two text fields are filled in differently. The `name` has two possible authors: the model writes it, or the server assigns one. The `description` comes from the workflow, and it is `null` when the workflow gives none. A named run without a description is therefore a normal payload.

Make the field optional in your code. In Python, with the event payload as a dict:

```python
def run_label(event):
    if event["description"] is None:
        return event["name"]
    return f'{event["name"]}: {event["description"]}'
```